Shift by shift, a mining company's reporting job counts the Claude conversations that employees start on their own machines. One night a bug swaps the start and end of the window, and the call comes back 400 Bad Request.

The job calls the Compliance API's local session list, `GET /v1/compliance/apps/sessions/local` (Claude Enterprise only), whose `created_at.gte`, `created_at.gt`, `created_at.lt` and `created_at.lte` filters follow two rules. First, each value is an RFC 3339 timestamp with a required UTC offset, like `2026-07-01T00:00:00Z`. Second, when both a lower and an upper bound are given, the upper must be later than the lower, or the request returns 400. Equal bounds pass only when `created_at.gte` is paired with `created_at.lte`. A valid window:

```bash
curl --fail-with-body -sS -G \
  "https://api.anthropic.com/v1/compliance/apps/sessions/local" \
  -H "x-api-key: $ANTHROPIC_COMPLIANCE_ACCESS_KEY" \
  -H "anthropic-version: 2026-10-21" \
  --data-urlencode "created_at.gte=2026-07-01T00:00:00Z" \
  --data-urlencode "created_at.lt=2026-07-01T08:00:00Z"
```